"Asynchronous coding and the end of the IDE with Spotify" is a Q&A in the Office Hours with Boris Cherny series. Cherny, Creator of Claude Code at Anthropic, interviewed Niklas Gustavsson, who is Chief Architect and VP of Engineering at Spotify. Their conversation covered life after the IDE (integrated development environment), throwing agents at 20 million lines of code, and why the fundamentals still apply.